Ingrid, a research software engineer, sketches a plan for exploring optimizations in Claude Code. One branch of her conversation would take on the parser, then split itself into three more branches, each trying a different algorithm with all the background intact.

The first step works and the second does not. A branch of this kind is a fork, a subagent that inherits the entire conversation instead of starting fresh, and a fork can't spawn further forks. Forking goes one level deep.

Ingrid can flatten the plan and start each fork from her main conversation, since forks suit trying several approaches in parallel from the same starting point:

```text
/subtask optimize the parser with a lookup table
```

She repeats the command for each algorithm, using `/fork` instead if agent view is turned off. Every running fork gets a row in the panel below her prompt, and each result arrives in the main conversation.